**Briefing: how tests shape the `register` method in Anthropic's Claude Code example**

**Context.** Chapter 08, the appendix of Anthropic's guide "Scaling agentic coding across your organization", demonstrates test-driven development, in which tests come first and the code is written to satisfy them. The subject is a Python user authentication system.

**The failing run.** Once the test file exists, Step 2 executes `pytest tests/test_auth_system.py -v`. Failure is the expected result, because the implementation has not been written. The guide predicts that all tests fail with an ImportError or similar.

**The implementation request.** Step 3 points Claude Code at those tests and names two security priorities:

```
claude-code --task "Implement the AuthSystem class to pass all the existing tests. Focus on security best practices for password hashing and JWT token management."
```

**What registration looks like afterwards.** In the code shown as the response, `register` works in a fixed order:

1. It validates the input. A regular expression checks the email format ("Invalid email format"), the confirmation has to match ("Passwords do not match"), and the password strength is tested.
2. It rejects an existing address with "Email already registered".
3. It hashes the password and creates the user.

**The password rule.** A password needs at least 8 characters, with an uppercase letter, a lowercase letter, a digit and a special character drawn from `@$!%*?&`.

**Link to the tests.** The earlier test file already expected some of these messages. One test submits `invalid-email` and looks for "Invalid email format", and another submits the password `123` and looks for "Password must be at least 8 characters".